After clicking quickly through several choices in `/claude-api build-eval`, a developer of a Claude-powered flashcard generator goes to lunch. On her return, nothing has been built. The chat shows a proposed set of textbook passages and a request for approval.

The pause is intended. The command builds an eval (input examples, a runner and a grader), and two points always need the user's explicit approval: the inputs and the grading method. At each one the interview states its proposal, asks for approval and waits for a clear yes. Silence does not count, and the interviewer's own judgment that the proposal looks fine does not count either. These two sign-offs are also the only places where she answers in prose; other decisions are normally a click. To continue, she types her approval of the passages or says what to change. A second pause of the same kind covers grading.